Glean, the context platform for enterprise AI in the Claude Marketplace, respects and enforces the existing permissions of the systems that its information comes from. Its listing says this keeps information within the access boundaries an organization has set. Glean Protect, another part of the platform, adds sensitive-content detection and AI security controls on top of that permission enforcement.